"Closed means the credentials are dead, right?" writes the administrator of a camping gear rental site after shutting a breached link to the reservations server.

Not for an MCP tunnel in Claude Enterprise. Archiving closes the tunnel's connections but leaves its setup tokens and connect tokens unrevoked, so an Owner revokes them separately:

1. On the **Tunnels** page, set **Status** to **All**.
2. Open the archived tunnel.
3. Revoke each token listed under **Setup tokens**.
4. Revoke each token listed under **Connect tokens**.

If a revoke fails, the Owner tells the engineer who runs the tunnel stack. One kind of tunnel is exempt: when the banner said "This is a beta tunnel," this step is skipped. The rental site's tunnel had no such banner, so every token in both lists needs revoking.